**MCP App**

An MCP App is an optional piece of a Claude plugin. It lets the MCP server behind the plugin's connector display interactive UI components in the Claude conversation. Developers include an MCP App when they want the connector to show that kind of interface, and they can skip it otherwise, since adding interactive UI is an optional step in building a plugin.